`saved_reports.md`, the file of saved report definitions in the report-builder skill of Anthropic's small-business plugin, prescribes one template for every entry. A `###` heading carries the report name, followed by two dates, a cadence, the full spec in the format from `report_spec.md`, and a list of revisions:

```
### <Report name>
Created:   <YYYY-MM-DD>
Last run:  <YYYY-MM-DD>
Cadence:   <one-off | weekly | monthly | quarterly>

<the full spec, in the format from report_spec.md>

Revisions:
  <YYYY-MM-DD> — <what changed and why>
```